The binder-gauntlet skill, from the anthropics/life-sciences repository, is meant to be used at every selection round of a protein binder design campaign, but it also covers late discovery. If the skill is found only at the end of the campaign, it says to run its checks in the listed order on the final set of designs. The validation dossier must then state that the skill was applied post hoc.